**Why a fully allowed shell still asks**

Tired of approving every command, a data engineer named Sunita allowed the whole `Bash` tool in Claude Code. Commands ran freely for days. Then a setup script step tried to write to the host credentials file, a permission prompt appeared, and she suspected that her rule had broken.

Her rule was fine. Claude Code 2.1.287 (October 1, 2026) changed whole-tool `Bash` allow rules so that they prompt for, rather than run, shell writes to files that Claude Code's file tools refuse outright. Those files are the Anthropic profile store and the host credentials file. The same change applied to allowing hooks, meaning hooks that approve the call, so moving her approval into a hook would not remove the prompt.

Sunita reads the command shown in the prompt and decides whether that write should happen.